Every month the finance lead at a veterinary-clinic software company asks the same thing: how much Claude did the whole company consume, and which teams and models drove it? The developer has been answering by emailing each team for screenshots.

For a Claude Console organization, one call replaces those emails. The usage endpoint of the Usage and Cost API, `https://api.anthropic.com/v1/organizations/usage_report/messages`, tracks token consumption across the entire organization and breaks it down in detail by model, workspace and service tier.

It belongs to the Admin API, so it needs an Admin API credential; a key scoped to a single workspace doesn't work. The Usage and Cost API is also a legacy API, and Claude Enterprise organizations can't call it. If the company is starting a new integration, the recommended choice is the Usage and Cost Analytics API, which is in beta.